**Q: My MCP server exposes a pile of tools and I only want Claude to use a few. Is it all or nothing?**

You have finer control. The beta MCP connector in the Claude Messages API lets you enable all of a Model Context Protocol (MCP) server's tools, allowlist specific ones, denylist unwanted ones, or give individual tools custom settings. This happens in the `mcp_toolset` entry in `tools`, where per-tool `configs` override `default_config`. An allowlist disables tools by default and enables the ones you name:

```json
{
  "type": "mcp_toolset",
  "mcp_server_name": "example-mcp",
  "default_config": {"enabled": false},
  "configs": {"specific_tool_name": {"enabled": true}}
}
```

For a denylist, leave `enabled` at its default of `true` and set it to `false` on the unwanted tools.